Kwame moved from a Linux workstation to a Windows one at his new job, and he still prefers writing Bash. Git Bash is already on the machine. He wants the folder name and model to stay visible while he works in Claude Code.

With Git Bash installed, the Claude Code status line (the bar showing a script's output) can run a Bash script directly on Windows. He sets `type` to `"command"` and adds `"command": "~/.claude/statusline.sh"` under `statusLine`, where `~` expands to his Windows home directory. The script reads session JSON from stdin and extracts fields with `grep` and `cut`:

```bash
#!/usr/bin/env bash
input=$(cat)
cwd=$(echo "$input" | grep -o '"cwd":"[^"]*"' | cut -d'"' -f4)
model=$(echo "$input" | grep -o '"display_name":"[^"]*"' | cut -d'"' -f4)
dirname="${cwd##*[/\\]}"
echo "$dirname [$model]"
```

If Git Bash is absent, Claude Code routes status line commands through PowerShell instead.